If you want Anthropic to operate the container for a Claude Managed Agents session, use an environment with `config.type: "cloud"`. If you would rather have bash, file operations and code execute on your own machines, the alternative is a self-hosted sandbox. The web tools `web_search` and `web_fetch` stay on Anthropic's servers in both cases. Even on your infrastructure, each tool call's input and output is sent to Anthropic's control plane. The setting for running the container yourself is `config.type: "self_hosted"`.